**I thought Claude's Android app integrations came with every plan, so why can't it see my step count?**

The integrations in general are supported on all plans, but health data is an exception. Claude for Android reads it through Health Connect, Android's central platform for health and fitness data, and that integration is in beta with narrower eligibility. When health data is missing or looks incomplete, confirm all three requirements:

- Your plan is Pro, Max or Ultra.
- You are located in the US.
- Your phone runs Android 14 or later.

If you meet them all, check next that Health Connect is installed, that your fitness apps are connected to it, and that Claude has access to the relevant data types.